**Our developers already reach Microsoft Foundry from Claude Code through our proxy, using `ANTHROPIC_FOUNDRY_BASE_URL`. I'm now rolling out Claude Desktop on 3P and wondering whether the URL needs a different format there.**

The format is the same. The Claude Desktop on 3P key `inferenceFoundryBaseUrl` takes the value that you would give Claude Code as `ANTHROPIC_FOUNDRY_BASE_URL`, so one value serves both settings. If Claude Code uses `https://llm-gateway.example.com/foundry`, enter that full URL, path included, as **Azure AI Foundry base URL** in Claude Desktop.

The key has been available since version 2.110.0. You must still set `inferenceFoundryResource` to the resource behind the proxy, and the URL should point only at a gateway or proxy that you run, since requests carry the Foundry credential.